**I locked down outbound traffic on my worker hosts. That restricts my agent's web search and web fetch too, doesn't it?**

No. Those two tools never run on your hosts. In Claude Managed Agents (beta), web search and web fetch execute on Anthropic's side, outside the sandbox, and this holds for a self-hosted sandbox just as it does for a cloud environment.

Your worker, the program that runs on your infrastructure, carries out the agent's bash and file tool calls and any custom tools it serves. Your network policy governs those. Web search and web fetch sit elsewhere, so limiting them means using the domain restrictions that Managed Agents offers for web search and web fetch.